Five proposals per sandbox per pass, one proof apiece, is the cap that meets a Claude Managed Agents agent trying to swamp the proposal reviewer with rule requests, and the breaker deals with the rejected ones. The cap does not remove the expense of `claude` mode, where every in-ceiling proposal, meaning one within the agent kind's maximum access, uses up a reviewer session. These limits come from the threat model of openshell-policy in anthropics/claude-quickstarts.